An engineer writing a warehouse inventory service in Go wants an agent with one built-in tool switched off. He copied the idea from a Python example that passes a plain dictionary, and he cannot see what type to put in the Go list.

In Claude Managed Agents (beta), per-tool settings for the `agent_toolset_20260401` toolset live in the `configs` array, named `Configs` in Go and C#. The Claude SDKs type each entry as a union, meaning a type with several alternative members. There is one member for each built-in tool, and the `type` field (`Type` in Go and C#) tells the members apart.

When an SDK takes typed values rather than plain dictionaries or hashes, the element type of the array is that union itself. He should therefore build every entry from the member type for its tool: an entry for `web_fetch` is constructed from the web fetch member.